# Pull request: explicit policies for the gardening Q&A agent

**Why.** Our agent on Claude Managed Agents (beta) answers questions that visitors type into a form, and we relay that text in `user.message` events. It has been running on the agent toolset's default policy, `always_allow`, which runs every `bash`, `write` and `edit` call without approval.

**Change (Python).**

```python
tools = [
    {
        "type": "agent_toolset_20260401",
        "default_config": {
            "enabled": False,
            "permission_policy": {"type": "always_ask"},
        },
        "configs": [
            {"name": "grep", "enabled": True,
             "permission_policy": {"type": "always_allow"}},
            {"name": "write", "enabled": True,
             "permission_policy": {"type": "auto"}},
            {"name": "bash", "enabled": True,
             "permission_policy": {"type": "always_ask"}},
            {"name": "web_fetch", "enabled": True,
             "permission_policy": {"type": "auto"}},
            {"name": "web_search", "enabled": True,
             "permission_policy": {"type": "always_allow"}},
        ],
    }
]
```

**Reasoning per tool.**

- `grep` reads sandbox files and changes nothing, so `always_allow` fits, as it would for `read` and `glob`.
- `write` gets `auto`, where the server allows, denies or pauses each call. `always_ask`, which holds calls for approval, would replace it on a tool whose changes outside the sandbox we could not undo.
- `bash` gets `always_ask` because we relay end-user text. `auto` treats that text as our own instruction, like all `user.message` text and the description in a `user.define_outcome` event. A custom tool that visitor text alone should not trigger would get `always_ask` too.
- `web_fetch` gets `auto`, since a fetched URL can carry data to the site it points to.
- `web_search` stays at `always_allow` because this agent handles nothing we would mind seeing in a query. If that changes, it moves to `always_ask`: `allowed_domains` limits which sites results come from, not what the query contains.

The `allowed_domains` lists for both web tools are left out of this snippet and still need to be set.